During a code review at a travel startup, Luis comes across a teammate's request that fetches a single job from their self-hosted agent environment. The version and beta header values were copied from an old script, and he wants to know which values to line them up with.

The call is the Claude API's Get Work Item endpoint, `GET /v1/environments/{environment_id}/work/{work_id}`, which retrieves one work item, meaning a unit of work in a self-hosted environment. It is a beta endpoint, and its examples send these two headers:

```
anthropic-version: 2026-10-21
anthropic-beta: managed-agents-2026-04-01
```

The same pair appears in the examples for `api.anthropic.com`, for Claude Platform on AWS and for Claude Models on Google Cloud (Anthropic managed). Both headers are listed as optional, and Luis can match the examples by setting exactly these values.